**Q: My Python poller for a Managed Agents self-hosted environment just sits there once the queue is empty. Can I make it quit when there's nothing left?**

Yes, that is the job of the `drain` option. The work poller is the SDK helper that polls a `self_hosted` environment's work queue and gives your code each claimed session. You create it with `work.poller()` in Python, `new WorkPoller()` in TypeScript, or `environments.NewWorkPoller()` in Go. Its `drain` option, spelled `Drain` in Go, sets whether the poller stops polling once the queue is empty rather than waiting for new work to arrive. Use it when you want to work through the queued items and then finish. Managed Agents is in beta, under the `managed-agents-2026-04-01` header.